`initial_events`, `initialEvents` and `InitialEvents` are three spellings of one parameter on the Claude Managed Agents (beta) session create request. The Java and PHP SDKs call it `initialEvents`, the C# and Go SDKs call it `InitialEvents`, and `initial_events` is the base name. Passing a single `user.define_outcome` event in it creates the session and starts work toward the outcome, the rubric-graded end result, in one call. A separate call to send events is then unnecessary for defining that outcome.